**The `bash` and `edit` tool configs in `anthropic_beta_agents`**

`bash` and `edit` are two of the tool configs under `items.tools.agent_toolset_20260401.configs` in the `anthropic_beta_agents` data source of the Anthropic Terraform provider (public beta). They share a layout of two read-only attributes. `enabled` is a Boolean. `permission_policy` has type Attributes and is described as the "Permission policy for tool execution."

```text
items.tools.agent_toolset_20260401.configs.bash
  enabled            (Boolean)
  permission_policy  (Attributes)
items.tools.agent_toolset_20260401.configs.edit
  enabled            (Boolean)
  permission_policy  (Attributes)
```